A consultant is writing a setup guide for a client who wants market data inside Claude. For each connector in the guide, he includes an exact list of the actions it exposes to the model, spelled as they appear, so that the client's staff recognize them.

The viaNexus vAST MCP (Model Context Protocol) server, which brings data from the viaNexus financial data marketplace to AI agents, provides six tools:

- `current_date`
- `get_rule`
- `create_rule`
- `delete_rule`
- `search`
- `fetch`

Three of the six names end in `_rule`: `get_rule`, `create_rule` and `delete_rule`. Two more, `search` and `fetch`, match the way viaNexus describes data access, in which agents search and fetch bundled NexusCore reference data alongside premium NexusEdge partner datasets. The remaining tool is `current_date`. All six are shown on the viaNexus vAST listing in the Claude marketplace.